Claude for Excel still needs to be activated by each user after an organization admin deploys it. The menu location depends on the platform. On Mac, the Claude add-in is activated from Tools, Add-ins. On Windows, it is activated from Home, Add-ins. After activating it, the user signs in and can start working with Claude in Excel.